**Building an AI tutor under human review: the Super Teacher approach**

Tim Novikoff, founder of the elementary school tutoring platform Super Teacher, divides the work of creating an AI tutor into two key components. One is a platform for automated instruction at scale, and the other is the educational content for that platform. In Anthropic's case study on the company, he describes AI as "simply a tool" for achieving a mission: serving children with high quality private tutoring at home and differentiated instruction in the classroom.

The company's safety bar shaped how that tool could be used. No code or content could reach children without explicit human review and approval, so the team needed a way to produce engaging lessons and interactive games rapidly while keeping that standard.

Super Teacher uses Claude in two distinct ways, and a person follows Claude in each. In software development, Claude generates the initial code for educational games and interactive components, and human engineers review it before deployment. As Novikoff put it, "No code goes into production without explicit human review and approval." In content creation, Claude provides first drafts of lessons, which experienced teachers transform into engaging learning experiences.

Novikoff said this arrangement changes where staff spend their time. Engineers can focus on high-level development. Content creators, who are former elementary school teachers, are freed from routine tasks and can enhance AI-generated content with vibrant graphics, music, sound effects and age-appropriate humor, which he called "the type of work they love to do."